**Where the growing history lives in a Ruby tool runner**

After an automatic tool loop has run for a while in the Anthropic Ruby SDK, the array that you passed as `messages` is unchanged. The beta tool runner (`client.beta.messages.tool_runner`) copies that array at creation, and does the same when parameters are assigned with `runner.params = …`. The up-to-date conversation, with tool calls and tool results, is found in `runner.params[:messages]`. `Calculator` below is an `Anthropic::BaseTool` subclass.

```ruby
my_messages = [{role: "user", content: "What's 15 * 7?"}]
runner = client.beta.messages.tool_runner(
  model: "claude-sonnet-5-6",
  max_tokens: 1024,
  messages: my_messages,
  tools: [Calculator.new]
)
runner.each_message { |message| puts message.content }

my_messages              # as it was
runner.params[:messages] # the conversation so far
```